**I added a deny rule for `EndConversation` in Claude Code and it did nothing. Should I use `--disallowedTools` or a hook instead?**

Neither will work. EndConversation, the tool Claude uses to end a session, never prompts for permission, and PreToolUse hooks don't run for it. While any other tool remains, deny and ask rules that name `EndConversation` have no effect, and neither `--disallowedTools` nor a `--tools` list can remove it.

The exemption is deliberate. The tool only ends the conversation and never reads or modifies files or data, and a safeguard of this kind holds only if the session it applies to can't turn it off.